**How to Point the Ralph Loop Plugin at Git Bash on Windows**

These steps apply the workaround that the Ralph Loop plugin's README gives for Stop hook failures on Windows. Ralph Loop is a Claude Code plugin whose Stop hook blocks Claude's attempts to exit and sends the same prompt back, so that work on a task continues across iterations.

1. **Confirm that Git for Windows is installed.** The hook, `hooks/stop-hook.sh`, is written in bash, and on Windows it needs Git for Windows in order to run properly.

2. **Open the cached hook configuration.** The file to change belongs to the cached copy of the plugin. The README lists its location as follows, where `<hash>` is a placeholder for that part of the path:

   ```
   ~/.claude/plugins/cache/claude-plugins-official/ralph-wiggum/<hash>/hooks/hooks.json
   ```

   The folder in this path is named `ralph-wiggum`, although the plugin is called Ralph Loop.

3. **Make the command call Git Bash explicitly.** Set the hook's `command` entry to this value:

   ```json
   "command": "\"C:/Program Files/Git/bin/bash.exe\" ${CLAUDE_PLUGIN_ROOT}/hooks/stop-hook.sh"
   ```

4. **Check which `bash.exe` the path names.** It should be `Git/bin/bash.exe`, the wrapper that comes with the proper PATH. Avoid `Git/usr/bin/bash.exe`, because that one is raw MinGW bash and has no utilities in its PATH.

For a detailed command reference and examples, run `/help` in Claude Code.